Rule R3 of the `k12-lesson-differentiation` science reference (anthropics/k12-teacher-skills) teaches up via the Observation → Representation → Explanation progression, routing below-level students up to grade-level explanation, not around it. Each tier has its own entry point. Below starts at Observation → Representation, structured and with supports, then moves into Explanation with a scaffolded CER (claim, evidence, reasoning) frame. At starts at Representation → Explanation with a standard CER. Above goes Explanation → Extension, through generalization, counter-phenomenon, quantification or engineering application.